**Q: A customer says they already registered a bucket with us for Enterprise Frontier Safeguards. Is there an API call that confirms it?**

Yes. Send this to the Claude Admin API with your Admin API credential:

```
GET /v1/organizations/external_storage
```

The Admin API's name for these buckets is External Storage, which explains why the path says `external_storage` and doesn't mention buckets. To see what this particular customer has registered for Enterprise Frontier Safeguards (EFS), pass their user profile ID in the `user_profile_ids[]` filter. It looks like `uprof_011CZkZCu8hGbp5mYRQgUmz9`, and the filter accepts up to 10 IDs. Make sure the value isn't blank, because an empty entry matches storage that your own organization holds.